**Replaying a turn that contains a `fallback` block**

*An assistant turn from the Claude API has a `fallback` block with thinking and tool calls ahead of it. Do I send it all back untouched to keep the thinking valid?*

No, this turn should be trimmed. From the first time you send it back, leave out these blocks when they come before the final `fallback` block:

- `thinking`
- `redacted_thinking`
- client-side `tool_use`
- unpaired `server_tool_use`

The `fallback` block stays where it appeared. This omission doesn't break the preserved-thinking check, which validates replayed thinking against the conversation before it. The Refusals and fallback documentation page asks for this under "Continuing the conversation" and carries the full list of blocks.